**Go developer here: which header and which field?**

*I'm writing a Go service against Claude Managed Agents, and a teammate's sample JSON has `async_tools` in it. Is this generally available, and does Go spell it the same way?*

Claude Managed Agents is in beta, and its beta header is `managed-agents-2026-04-01`. Async tools are a setting that you choose at the moment you create a session. In raw JSON the field is `async_tools`, as in your teammate's sample, but the Go SDK names it `AsyncTools`. C# uses `AsyncTools` too, while Java and PHP use `asyncTools`. One thing to watch when mapping the field: the API answers `"async_tools": null` with a 400, so leave the field out when you don't want async tools.